To see which worker keys exist after restoring a self-hosted Claude Managed Agents database, go through the environments one at a time. Start with `ant beta:environments list`, which gives the environment IDs. Then change to the top directory of the old release's archive and, with the server reachable at `http://127.0.0.1:8400`, pass each ID as `-env` to the `list-keys` command of `cma-server-admin`:

```bash
echo "$ANTHROPIC_API_KEY" | ./cma-server-admin list-keys \
  -base-url http://127.0.0.1:8400 -env <env-id> \
  -key-file - -all
```